**Q: Which Claude Code marketplaces count as "community"? I figured it meant anything published by users.**

The community tier is narrower than that. It consists of three marketplace names:

- `claude-community`
- `claude-plugins-community`
- `healthcare`

Claude Code accepts these names for marketplaces sourced from `github.com/anthropics/` repositories. A marketplace, which is the catalog Claude Code fetches plugins from, is third-party when its name is neither one of these three nor an official name. That applies to one your coworker or your organization publishes. A community name doesn't tell you what each plugin in the catalog does, so review any plugin from these marketplaces before installing it.